A language-tutoring company has built its lesson-prep routine around several early-access Claude features. The developer who maintains it is asked to switch on the company's own encryption key, and plans to assume that anything not named as affected will keep working.

That assumption is unsafe on Claude Enterprise. Features in beta or research preview might fall outside the coverage of customer-managed encryption keys (CMEK), and they can break in organizations that use CMEK. Anthropic publishes a list of features that CMEK turns off or changes, such as Code Review and Claude in Slack, but that list is not exhaustive.

The step to take comes before setup: go through the list with the team. For the tutoring company, that means comparing it with the features lesson prep relies on and treating each beta or research preview feature as possibly uncovered.